An agent in Claude Managed Agents (beta) can authenticate to an MCP server while its sandbox holds no token at all. The token is attached in transit: a proxy run by Anthropic looks the credential up in the vault (the Anthropic-managed credential store) and puts it on the outgoing request. MCP tool calls take this proxied route.